**Layout of the `data-consolidate` data quality report**

The data quality report from the `data-consolidate` skill in Anthropic's Claude for Manufacturing plugin is an HTML page in the house artifact style, defined in `../../shared/artifact-style.md`. It uses a freshness banner, stat tiles for rows in versus rows joined, a status pill per mismatch class, and a proposal block for anything awaiting a yes. Each mismatch class, a category of unmatched records, is headed by its plain-language name with the number in brackets, such as "Format drift (class 2)". The block shows its count, example rows and how many records would join if the fix were applied.